Usage analytics, as Anthropic's Enterprise AI Transformation Guide describes them, track every AI interaction that takes place during an AI pilot. The guide recommends deploying them and lists four things they should capture: time spent, features accessed, tasks completed, and error rates encountered. The recommendation belongs to the guide's advice on measurement discipline, which aims to make a pilot's impact and adoption easier to measure.